`pg_restore` loads the decrypted backup into a second database during a Kubernetes restore of self-hosted Claude Managed Agents. It must have the same major version as the database server. First connect to the `postgres` database as a database administrator and create the target:

```sql
CREATE DATABASE <database>_restored OWNER <role>;
```

Then run the load, with the connection string's database changed to `<database>_restored`:

```bash
age -d -i cma-backup.agekey cma_server-<old-version>.dump.age \
  | PGSSLMODE=require pg_restore -d '<connection-string-for-restored-database>' --no-owner --exit-on-error
```

After an error, fix its cause, run `DROP DATABASE <database>_restored;`, and repeat both steps.